Before writing any code, a platform engineer at a shipping insurer has to tell the Claude Enterprise primary owner what credentials her nightly job needs. The job will read spending totals per employee, look up each person's cap, and sometimes change it. She assumed that meant one key per service.

One Enterprise Admin API key can cover the whole job, provided it holds the scopes (permissions) of every API that the job calls. The cost endpoint of the Usage and Cost Analytics API requires `read:analytics`. In the Spend Limits API, `GET` endpoints need `read:spend_limits`, while `POST` and `DELETE` endpoints need `write:spend_limits`.

The primary owner creates the key in claude.ai and selects the scopes at creation, so she should request all three up front. The Spend Limits API is limited to Claude Enterprise organizations; Claude Platform (Claude Console) organizations cannot use it.